**I'm moving to another team and will be removed from a GitHub repo that I'd added to one of my Claude projects. Does that wipe out all the conversations I had about that code?**

Your conversations stay. Once your access to the repository ends, Claude maintains the conversation history in the project. What you lose is the view of the repository: its contents can no longer be viewed in any project where it was added earlier through the GitHub integration, and the repository preview is removed. In practice, you keep the record of what you and Claude discussed, but the project won't let you look through that repo's files anymore.